`tool_choice` is the Claude API parameter that controls when Claude uses the tools supplied with a request. Its default value is `{"type": "auto"}`, which leaves the decision to Claude: it may call a tool or answer without one. The value `{"type": "none"}` means Claude cannot use tools at all. A request that omits `tool_choice` behaves as if it contained this setting:

```json
{
  "tool_choice": {"type": "auto"}
}
```